Adding web information to the rows of a dataset, comparing many documents with current sources, and running analysis code across many files are all bulk jobs that need tools the Claude API runs on its side. Every one of those server tools can take part in batch processing. The server-side agentic loop stays the same as in synchronous requests, with the difference that each turn in a batch is allowed more iterations before reaching its limit.